Tuning a merge queue is the wrong move when the shortage lies elsewhere. If every pull request is waiting longer and runner queue age has risen as well, the likely explanation is capacity. Anthropic's On-Call Kit handles this case in `skills/triage/references/merge-queue.md`, its fictional worked example, where the correlation table reads "capacity, not the queue — route to runner-infra" and instructs the triager to load `runner-infra.md` with the warning "don't tune the queue."